If a batch of direct requests to `claude-opus-5-6` uses up that model's rate limit, consultations that name it as advisor are affected as well, because the Messages API's beta advisor tool counts against the same per-model bucket. The executor model's request survives this, and the throttled consultation shows up as `too_many_requests` in the advisor's tool result. Exhausting the executor's own limit has a harsher outcome: the entire request fails, and the status is HTTP 429.